After each run of her reporting script, data analyst Mei opens the output folder to see which files arrived and how big they are. She would rather have the script print that.

A pattern for this appears in the Claude Cookbook notebook "Claude Skills for financial applications" (October 15, 2025; Anthropic Python SDK 2.0.0 or later). Each step, using Claude's Excel, PowerPoint or PDF Skill, returns a list of download results through the notebook's own helper code. The notebook joins the three lists and prints each file's name and size in KB:

```python
import os

all_results = excel_results + ppt_results + pdf_results
for i, result in enumerate(all_results, 1):
    if result["success"]:
        print(f"{i}. {os.path.basename(result['output_path'])} ({result['size'] / 1024:.1f} KB)")
```

`os.path.basename` strips the folder path from `output_path`. Only results whose `success` value is true are printed, so a failed download does not appear in Mei's list.